A public library's reference chat stores Claude's reasoning beside each answer so that librarians can review it. About a third of the records have no `thinking` block at all, and the developer wants a checklist before touching any code.

On the Claude API there are four causes, listed here from most to least likely:

1. With adaptive thinking, Claude skips thinking on requests that it can answer directly, such as opening hours.
2. On some models, thinking stays off until the request sets `thinking`.
3. The request forced a tool call, with `tool_choice` set to `any` or a named tool, so the response starts with the call.
4. The thinking setting changed during a tool loop, and the API dropped thinking for that request without an error.

Where the requests needed more reasoning, the developer should raise effort.